**Local Claude Code usage isn't attributed to its project**

*A colleague runs Claude Code on her laptop for a project, but some of that usage appears with no project ID in our report. How can that happen?*

It can happen when she can't open the project. The Usage and Cost Analytics API reports some Claude Code or Cowork usage from a person's own computer without a project ID if the project is one that person is unable to open. The project might have been deleted, might sit outside your organization, or might be someone else's private project. In a report grouped by both project and project tag, a beta feature with the header `analytics-usage-cost-2026-08-24`, that usage sits in a row that also has no tag value.